An organization that sits under a parent organization can see the Compliance API reported as `enabled` for either of two reasons. The value may be inherited from the parent's configuration, or the Compliance API may be on for that organization by itself. When it is not on by itself, the organization reads whatever the parent's configuration gives. This is how the `state` field behaves in the Claude API's beta Get Compliance Settings endpoint, `GET /v1/organizations/compliance_settings`.